Both halves of a Claude Managed Agents conversation are events: what the user sent has the type `user.message`, and what the agent answered has the type `agent.message`. Listing the two together in the `ant` CLI means naming each type separately, which works because `ant beta:sessions:events list` accepts its `--type` flag more than once:

```bash
ant beta:sessions:events list \
  --session-id session_01JZCh78XvmxJjiXVy3oSi7K \
  --type user.message \
  --type agent.message \
  --format auto
```